Someone on a surveying firm's report-drafting project registered an Amazon S3 bucket with Anthropic under a plan that was later dropped. No workspace ever used it, and the team wants the registration cleared.

The registration is an External Storage, Anthropic's record of a customer-owned bucket for Enterprise Frontier Safeguards (EFS, in beta). The Python SDK removes it through the Admin API and returns an object with its `id`:

```python
import anthropic

client = anthropic.Anthropic()

deleted = client.beta.organization.external_storage.delete(
    "estrg_01SDCCSbTxrXDpWc1phhtcfK"
)

print(f"id: {deleted.id}")
```

A bucket whose status is `pending_configuration` or `available` has its record deleted at once. Anthropic refuses the call for an `active` bucket. It also refuses while the organization's policy lists the bucket, so the team has to take the bucket out of the policy first if it appears there. The S3 bucket itself is not deleted.